**Briefing for administrators: control and safety changes in Claude Code 2.1.221 to 2.1.223**

Claude Code, Anthropic's agentic coding tool, gained several controls across these three releases.

*Marketplace policy (2.1.223).* The managed settings `strictKnownMarketplaces` and `blockedMarketplaces` govern which plugin marketplaces are allowed or blocked. Both now accept owner wildcard entries written as `"owner/*"`, so one entry covers every marketplace repo under a GitHub org.

*Restricted models (2.1.223).* Workflow agents, forked skills, slash commands and resumed background agents can each request a particular subagent model. When that model is restricted, the parent model runs in its place, and Claude Code now warns that this happened.

*Remote Control auto-start (2.1.222).* Remote Control lets web and mobile clients attach to a session. A repository's own settings files, `.claude/settings.json` and `.claude/settings.local.json`, can no longer switch its auto-start on. They keep the power to switch it off. Enabling it is done at user scope through `/config`.

*Messages between agents (2.1.222).* In auto mode, a permission classifier judges actions. Messages that go to other agent sessions through `SendMessage` now pass through that classifier before they are dispatched.

*Credential files in the sandbox (2.1.221).* On Linux and WSL, a sandbox credential file can be given `mode: "mask"`. Sandboxed commands then read a sentinel copy, which is a stand-in for either the whole file or only the spans captured by an `extract` regex, and the sandbox proxy substitutes the real value on egress. On macOS, file masking falls back to `deny`.